**How to Dictate a Message to Claude**

Dictation lets you speak a message to Claude instead of typing it. Your words appear as text in the message box and Claude's reply arrives as text, so nothing changes except how you enter the message. It understands many languages, and you can use it in Claude on the web, in the desktop app and on mobile.

**On a computer**
1. Press the mic.
2. Say your message.
3. Send it when you are ready.

**On a phone**
1. Tap the mic.
2. Say your message.
3. Tap the arrow to send.

**With hold to talk**

Where the app offers hold to talk, you have another option: keep the mic held down while you speak, and release it to send.

**When these steps are the right ones**

Claude also has voice mode, a spoken conversation in which Claude answers aloud. Pick dictation over voice mode in three situations. The first is a long, untidy request, since speaking is quicker than typing and Claude can make sense of rough phrasing. The second is a prompt you want to check first, because the text sits in the message box where you can edit it before sending. The third is a reply you need in writing, such as a plan, a table or a draft that you will look at, copy or edit.

**Continuing a voice conversation**

Voice mode conversations are saved like any other chat, so dictation can pick one up. Reopen the chat at your desk, read what you talked through earlier, and dictate the next message.